A release engineer is tired of merging changes with cryptic variable names, no comments and missing tests, and he would like an automated step to clean them up after developers write them.

Palo Alto Networks was building something along these lines. According to its Claude Platform case study, the company was pioneering an AI post-processing system using Claude that improves code quality and security in CI/CD, the continuous integration and delivery pipeline through which code changes pass. The system does three things automatically: it improves variable names, adds code comments for readability, and generates unit tests. The case study says it does this while maintaining Palo Alto Networks' rigorous security standards. It was described as one of the company's innovative uses of Claude on Google Cloud, beyond the code completion and code chat that developers used in their editors.